**`clear_tool_uses` at a 150K-token trigger**

With its trigger at 150K tokens, the `clear_tool_uses` edit of context editing (Claude API, beta `context-management-2025-06-27`) does not remove a large tool result when it arrives. The result sits in context for a few turns, and the edit fires once accumulated results push the total past the threshold. In the Claude Cookbook's run of August 9, 2026, a ledger landed on turn 2 at 148,560 tokens in context, and the context dropped to 14,799 tokens on turn 6.